Must a server push status updates for a paused job to get its answer? Amara, who maintains a small bookkeeping assistant's Model Context Protocol (MCP) client, asks this because her code only checks on jobs at intervals, while a colleague would like the server to announce changes.

In MCP proposal SEP-2322 (created 2026-02-03), the persistent tool workflow is shown with polling. The client calls `tasks/get` repeatedly, first spotting the `input_required` status that means the server needs more information, and later spotting `completed`. Neither the workflow nor its example uses Task Status Notifications, which are optional. Amara's polling design matches what the proposal shows. Her colleague's idea is not ruled out either, since SEP-2322 does not preclude using those notifications.

The proposal is Final and kept as a historical record, so later changes appear only in the current MCP specification and its changelog.